**Q: I'm new to the Anthropic Python SDK. What comes back from `client.messages.create()` isn't a dict. How do I turn it into JSON or a regular dictionary?**

The message you get from the Claude API through the Python SDK is a Pydantic model, meaning a typed Python object with attributes such as `content`. It has two conversion helpers. `to_json()` serializes the model to JSON, and `to_dict()` gives you a plain dict.

```python
import anthropic

client = anthropic.Anthropic()
message = client.messages.create(
    model="claude-opus-5-6",
    max_tokens=1024,
    messages=[{"role": "user", "content": "Hello"}],
)
print(message.to_json())
print(message.to_dict())
```

Choose `to_json()` when you want the serialized form, for example to write the reply to a file. Choose `to_dict()` when the rest of your Python code works with ordinary dictionaries.